"What happens if we forget to write a rule for something?" Elena, a site reliability engineer at an online retailer, asks this in a design review for an agent that will work in the team's self-hosted sandbox. She also wants to know whether she could reconstruct events afterward.

For NVIDIA OpenShell, Anthropic's Claude changelog of Sep 28, 2026 answers both points in one sentence: "It blocks anything a rule doesn't allow and logs every decision." An action that no rule allows is blocked, so a forgotten rule leaves that action closed off. And every decision OpenShell makes is logged, which gives Elena a record to review.

This applies to her setup because OpenShell can serve as the runtime for self-hosted sandboxes in Claude Managed Agents, in public beta. Its rules cover the tools, files, network connections, and data that an agent can reach.